**I'm building an app that runs inside Zoom meetings with the Zoom plugin from knowledge-work-plugins. Is the zoom-rest-api skill mandatory for that?**

No, it is optional. The Zoom plugin's In-Meeting Apps guide, in Anthropic's knowledge-work-plugins repository, lists three skills for building Zoom Apps that run inside a meeting. The primary one is `zoom-apps-sdk`. The `oauth` skill covers authentication. The third, `zoom-rest-api`, is for server-side API calls, and it is the only one of the three that the guide marks as optional. If your app makes no server-side calls to Zoom's API, the other two skills are the ones the guide points you to.